# Anatomy of a create-session request for Claude Managed Agents on Amazon Bedrock

On Amazon Bedrock, the beta Claude Managed Agents API starts a session with `POST /anthropic/v1/sessions`. Two headers are optional: `anthropic-version`, a string, and `anthropic-beta`, an array. In the body, only `agent` and `environment_id` are required. Fields such as `budget`, `execution_identity` and `initial_events` may be added.

**Which agent runs.** The `agent` field takes three forms. A bare agent ID string pins the agent's latest version for the session. An object that carries both `id` and `version` selects one specific version. An object whose `type` is `agent_with_overrides` refers to an agent and changes parts of its configuration for this session.

**Where tools run.** The session's built-in tools execute in a sandbox, and `environment_id` identifies that sandbox by its ARN (Amazon Resource Name). The value begins with `arn:`, holds at most 2048 printable ASCII characters, and cannot contain a space or a `#`.

**What the session hears first.** `initial_events` delivers events at creation time. The only supported event type is `user.message`, the array holds at most 50 entries, and they are processed in order. Sending null is the same as leaving the field out. Each event has a `content` array made of `text`, `image` or `document` blocks.

The request below uses the string form of `agent` and opens with one text message. The values in angle brackets are placeholders.

```http
POST /anthropic/v1/sessions

{
  "agent": "<agent-id>",
  "environment_id": "<sandbox-arn>",
  "initial_events": [
    {
      "type": "user.message",
      "content": [{"type": "text", "text": "Summarize the open tasks."}]
    }
  ]
}
```